**Who runs a custom tool after it's approved, Anthropic's side or mine?**

*Sketching a sequence diagram for Claude Managed Agents. A custom tool is set to `always_ask`, and I need to know which box executes it.*

Your box. Custom tools in Claude Managed Agents (beta) are run by your application, and sending a `user.tool_confirmation` event with `"result": "allow"` doesn't change that. The sequence is:

1. An `agent.custom_tool_use` event arrives with `evaluated_permission` equal to `"ask"`.
2. You send the confirmation, passing the event's ID as `tool_use_id`.
3. If you allowed it, your application executes the tool and sends the custom tool result.

A custom call that still lacks its result when the session has nothing else to do is listed in `stop_reason.event_ids` of the `session.status_idle` event. Skip any call that closed before you ran it, such as after an interrupt.